Firmware engineers at an e-bike maker are upgrading their internal assistant from Claude Opus 4.7 to Claude Opus 4.8. They wonder whether their tuning notes are obsolete, and a manager hopes the newer model will let them run everything more cheaply.

The notes still hold. Effort, the Messages API setting `output_config.effort` that trades thoroughness against token use, follows the same guidance on Claude Opus 4.8 as on Claude Opus 4.7. The agent that edits motor-controller code starts at `xhigh`, the recommended beginning for coding and agentic work. Most other jobs where intelligence matters, such as analyzing battery test results, belong at `high`.

The manager's saving has a condition. On Claude Opus 4.8, `medium` or `low` should be adopted only after the team has run its evals at that level and measured that quality holds. Until those numbers exist, the higher levels stay in place.